# Analytics Platform and Research Platform Compared

Anthropic's Claude for Financial Advisors plugin has a skill, `/pre-meeting`, that assembles a client review document. Two of its inputs are handled in very different ways.

| | Portfolio analytics platform | Research platform |
|---|---|---|
| Example | BlackRock Advisor Center | Capital Group |
| What is read | Allocation, risk, scenario and fund-health results | An asset manager's published research on a topic, never on the household |
| Who reads it | Claude runs the reads | Only the `claude-for-financial-advisors:research-read` subagent, never the main agent or a `source-extract` |
| Dependence on the save | Reads run once the saved portfolio exists | Does not wait on the analytics save |
| What comes back | Results that Claude folds into the document | Findings, citations and links written by the subagent |

**An extra step on the analytics side.** After the reads, Claude benchmarks the risk read to the closest model returned by the allocation read. The benchmarked call supplies tracking error and the active contribution behind it, which turns an allocation difference into its impact.

**Placement of analytics.** Results sit inside Portfolio Review under three separate labels: **Volatility & risk drivers**, **Stress test impact** and **Allocation vs. closest model**. Each can be omitted independently, so one missing read leaves the other two in place. The skill rules out a trailing section for them, and it sends fund-health ideas and risk flags to Talking Points as plain-English points.

**A missing research platform.** When none is connected, the document has no entry for it on the Data Note's Sources line, no "— pending" or gap line, and no action item to find research. An advisor-named topic is still written up as a talking point from the household's own sources and the advisor's question. In that case Claude mentions the missing connection once in chat, unless the advisor already said they don't have it.